**Structure-based chunking**

Structure-based chunking divides text along the document's natural structure: its headers, paragraphs and sections. For a RAG (Retrieval Augmented Generation) pipeline built with the Claude API, it gives the cleanest and most meaningful chunks, because each one is a complete section. The limit is that it only works when the document structure is guaranteed, as with well-formatted Markdown files. Many real-world documents are plain text or PDFs without clear structural markers.